**Q: If the Files API isn't beta anymore, is leaving `files-api-2025-04-14` in my requests harmless?**

It won't break them, but it isn't neutral. The Files API left beta on the Claude API on August 19, 2026. After that, the `files-api-2025-04-14` header was no longer required, either on `/v1/files` endpoints or on Messages API requests that reference an uploaded file.

`/v1/files` requests that kept sending the header continued to work, and they returned the previous response format. Requests without it got the current format. So the header decides which response shape your `/v1/files` code receives. Before deleting it from an existing integration, check that your parsing handles the current format.